"Archive the workspace first, then the key will delete" was the plan at a board-game publisher winding down its rules-explainer bot. The bot's Claude workspace is now archived, and the encryption key configuration is still there.

The Anthropic Terraform provider manages that configuration as `anthropic_external_key`. `terraform destroy` deletes it only while no workspace uses the key, and archived workspaces count. Attaching a key to a workspace is also one-way, so detaching it is not a way around the condition.

What the publisher can do is have Terraform stop managing the key. That takes a `removed` block for the resource containing this setting:

```hcl
lifecycle { destroy = false }
```

Terraform then lets go of the key without trying to delete it. For any future key, the moment to decide is before attaching it to a workspace, while deletion is still possible.